From a terminal or from code, a team hosting its own Claude Managed Agents sandbox has worker tooling available. On the command line, `ant` (the Anthropic CLI) offers `poll` and `run` under `beta:worker`, typed as `ant beta:worker poll` and `ant beta:worker run`. In code, the poller is written `environments.work.poller(drain)`, a toolset appears under the name `beta_agent_toolset`, and the worker is `EnvironmentWorker`, which has `run` and `handle_item`.